**We've got a new hire who will mostly live in Claude Code. Which Claude Console role makes sense, and what does it let them do?**

Look at the Claude Code User role. In the Claude Console, a person with this role can:

- use the playground and Claude Code
- access the Claude Code workspace in your organization
- view MCP tunnels

That goes a step beyond the plain User role, which is limited to the playground and viewing MCP tunnels and so does not include Claude Code. Managing API keys is not among the Claude Code User permissions; that ability is part of the Limited Developer and Developer roles. An Admin assigns the role.